**`tool_response.bashEditDiff` in PostToolUse hooks**

`bashEditDiff` is a field of `tool_response` that a Claude Code `PostToolUse` hook can receive after a Bash command changes files in a Git repository. It covers what changed under the repository while the command ran, and it requires Claude Code v2.1.269 or later. Files that Git ignores and files in submodules aren't listed. Background commands and read-only commands carry no diff. The list is in public beta and best effort, and whether Claude Code records it depends on the permission mode and the `bashEditDiffEnabled` setting.